Claude Skills are documents of instructions and domain knowledge that Claude can choose for itself. Anthropic wrote on November 12, 2025 that Claude can autonomously identify and load relevant skills based on the task at hand, on the condition that it is equipped with the skills and the necessary tools to read them. Anthropic's example is a request to build a landing page or create a React component, where Claude can load a frontend design skill and apply its instructions just-in-time.